A warehouse inventory bot announces its plan, makes many separate lookups, then writes a long recap after adjusting a single stock count. Floor staff just want the change made and confirmed.

On Claude models that support it, the effort parameter (`output_config.effort` in the Messages API) applies to all output tokens, so it shapes both tool calls and the explanations around them. Lower levels tend to make fewer calls, merge several operations together, act without preamble, and confirm tersely when finished. In the Python SDK, the bot's request could include `output_config={"effort": "low"}`.

Higher levels lean the other way. They might call more tools, describe the plan before acting, summarize changes in detail, and write more comprehensive code comments. That profile could suit the same company's code-refactoring agent, whose reviewers read the summaries. These are tendencies, so neither pattern is guaranteed on a given request.